**Q: I assumed the Outlook part of Claude for Microsoft 365 wasn't fully released, and that only the Excel, PowerPoint, and Word parts were. Is that right?**

That is mistaken. Anthropic lists all four parts of Claude for Microsoft 365 with the same status: Claude for Excel, Claude for PowerPoint, Claude for Word, and Claude for Outlook are generally available. The condition is the plan. General availability covers all paid Claude plans, so the Outlook integration is offered on the same paid plans as the Excel, PowerPoint, and Word integrations.